**Q: I was expecting the commerce-agents retail example to ship its own session and identity code under `examples/retail`. Doesn't it?**

It doesn't. Sessions and identity in the anthropics/commerce-agents retail example come from `demo_common/`, the host code that the four example APIs (retail, travel, telecom and entertainment) share. The session store is in `sessions.py` in that directory. In this setup a session id stands for one of two things: a demo profile, or the one merchant. To see how the retail demo decides who a session belongs to, read `examples/demo_common/` rather than the retail folder.